**An unexpected version became "latest" in the MCP Registry**

Suppose a Model Context Protocol (MCP) server has published semantic versions up to `3.0.0-rc.2` and then publishes a string that the MCP Registry cannot parse as semantic. The new entry takes the "latest" mark regardless of whether it would otherwise sort ahead of or behind the earlier ones. The registry, currently in preview, always gives that mark to versions that fail semantic parsing. The cause of the surprise is a new version that does not conform to semantic versioning.